**January 4, 2027 deadline for servers reached from cloud sessions**

January 4, 2027 was the date by which certain servers had to be updated to stay reachable from cloud sessions in Claude Code on the web. Connections to them were scheduled to end on or after that day. Claude Code 2.1.353 (December 18, 2026) announced the deprecation, which applied to servers supporting only DSA or the original Diffie-Hellman.